**Q: I just installed the Marketing plugin from Anthropic's knowledge-work-plugins repository and I'm not sure what to type. What are the slash commands?**

The Marketing plugin provides seven slash commands, each a shortcut that starts one kind of marketing task:

- `/draft-content` drafts marketing content such as blog posts and press releases.
- `/campaign-plan` generates a full campaign brief.
- `/brand-review` reviews content against your brand voice, style guide and messaging pillars.
- `/competitive-brief` researches competitors and compares positioning and messaging.
- `/performance-report` builds a marketing performance report.
- `/seo-audit` runs a comprehensive SEO audit.
- `/email-sequence` designs and drafts multi-email sequences.